Do you need a separate apply and a validation step before attaching an encryption key to a workspace? Look at the platform in your Anthropic Terraform provider block, because the key's location doesn't decide it. For the Claude API the answer is yes: apply `anthropic_external_key` alone and validate it first. For Claude Platform on AWS, attaching performs the check. On both, the irreversible attachment is made by setting `external_key_id` on the `anthropic_workspace`.